# Locale in a Zoho Books Month-End Close

A month-end close depends on three facts about a business: its country, its currency, and when its financial year begins. The month-end-prep skill in Anthropic's small-business plugin includes a reconciliation reference for ledgers kept in Zoho Books, and that reference names the connector call that supplies all three. The call is `get_organization`, which returns `country_code`, `currency_code` and `fiscal_year_start_month`. It is also one of the two ways to obtain the `organization_id` that every connector call takes, the other being `list_organizations`.

Of the three fields, `fiscal_year_start_month` needs the most care. It is a zero-based month index, so `0` means January. The financial year ends on the last day of the month before the indexed month. A value of `0` therefore describes a year that opens in January and closes on the last day of December.

The skill tells Claude when to fetch these values and what to do with them. If the business context does not already carry country, currency and fiscal year start, Claude reads them from `get_organization` at the start of the close. From then on they serve three purposes:

- They apply to every amount in the close.
- They apply to the thresholds.
- They decide whether Step 9 of the close sequence offers `/tax-prep`.

The governing rule for all of this is kept in the plugin's shared file `shared/currency-and-locale.md`, which the Zoho Books reference points to. The plugin assists with small business workflows but does not provide financial or tax advice, and its outputs should be reviewed by the owner and, where appropriate, a qualified professional.